Every failure in a sports-commentary bot lands in the log as "generation failed." The bot, written in Rust, streams Claude's match recaps to a fan channel, and its operator wants to single out the cases where the API reports a problem after the recap has begun.

The Claude API Rust SDK gives that case its own variant. An API error in the middle of a stream is `anthropic::StreamError::Event`, and it has a `kind()` method that the bot can call when logging the failure. The place to watch is the event loop:

```rust
while let Some(event) = stream.try_next().await? {
    if let Some(text) = event.text_delta() {
        print!("{text}");
    }
}
```

The code that receives the error checks for `anthropic::StreamError::Event` and records `kind()`. Since the SDK doesn't retry a stream after it starts, any second attempt at the recap has to come from the bot.